An admin onboarding ten developers to Claude Code might look for a way to prepare ten API keys in advance. The Claude Console doesn't offer manual key creation in the workspace where those keys live. Instead, each developer signs in to Claude Code with their Claude Console account, which adds them as a member and mints their own per-user key. On Claude Platform, the place where this happens is the Claude Code workspace, which Anthropic creates automatically.